How much output does one sublease summary take? Anthropic budgets 3,100 tokens on Claude Haiku 5.5 and twice that, 6,200 tokens, on Claude Opus 5.5. Neither number is the length of the visible summary alone, because the model's thinking is counted in it too. Both are the output token counts in Anthropic's legal summarization cost estimate, and real output length varies by document and by run.